A developer at a HIPAA-enabled organization maintains a clinic scheduling assistant built on the Claude Messages API. She tried adding a short status line that users could read while Claude works, and now each of those requests fails with a 400 error.

The status line came from thinking titles, which she requested with this beta header:

```text
thinking-display-titles-2026-12-01
```

Thinking, the reasoning Claude does before it answers, is HIPAA eligible. Thinking titles, the short status lines shown while Claude thinks, are not. When a HIPAA-enabled organization sends a request carrying the `thinking-display-titles-2026-12-01` beta header, the request returns a 400 error.

The fix is to stop sending that header. The assistant can keep using thinking itself through `/v1/messages` with the `thinking` field, which is the endpoint that the HIPAA eligibility covers.